When a Class I or Class II device has predicates, meaning earlier cleared devices to compare against, protocol research needs a small and relevant sample of them. Anthropic's clinical-trial-protocol skill, published in the anthropics/healthcare repository, sets that sample at 3-5 recent predicates. Claude finds them by searching the FDA 510(k) Database for the device type, favoring those from the last 5-10 years whose indication is similar. These instructions form Step 2A.3b of the skill's research-protocols reference, titled the 510(k) Research Track.